A chat-room bot for a game localization team posts recent translation jobs on request. The jobs are Message Batches, sets of Claude requests sent together. The bot should fetch a further chunk only when one exists and log what it is about to ask for.

A page returned by a list method in the Anthropic Python SDK offers three methods for such granular control. `.has_next_page()` reports whether another page follows, `.next_page_info()` returns the details used to fetch it, and `.get_next_page()` retrieves it.

```python
from anthropic import AsyncAnthropic

client = AsyncAnthropic()


async def post_jobs() -> None:
    first_page = await client.messages.batches.list(limit=20)
    if first_page.has_next_page():
        print(first_page.next_page_info())
        next_page = await first_page.get_next_page()
        print(len(next_page.data))
```

Only the list call and `.get_next_page()` take `await`. For non-async usage with the `Anthropic` client, remove `await`.